Hoping to debug only when needed, an apartment-maintenance chat service asks the Claude API to explain cache misses on just the requests that follow an expensive one. The answer keeps coming back as `previous_message_not_found`.

Cache diagnostics, the opt-in server-side comparison of consecutive requests available on some platforms, needs a `diagnostics` object on every request. The first one sends:

```json
"diagnostics": {"previous_message_id": null}
```

Each later request sets `previous_message_id` to the `id` of the previous response, which chains the conversation together.

`previous_message_not_found` means no comparison was made. It typically appears when the previous request left the object out, ran in another workspace, or is too old. Sampling occasional requests produces the first case. The service should attach the object on all turns, store each response's `id`, and keep a conversation's requests in one workspace.